**`/plugin-name:skill-name`: plugin skill namespacing in Claude Code**

`/plugin-name:skill-name` is the form under which a plugin skill runs in Claude Code. A plugin skill is stored at `<plugin>/skills/<skill-name>/SKILL.md` and loads wherever the plugin is enabled. Because the plugin's name is part of the command, a plugin skill can share its name with a skill in an enterprise, personal, project, nested, or added-directory location. In that case both skills load, and neither one replaces the other.